An agent that starts calling tools with no word about its intent, then reports little through a long sequence of calls, is showing behavior that Claude Fable 5.2 sometimes exhibits. To keep users informed, put two requests in the prompt. One asks for an opening line that says what the model is about to do, and the other asks Claude Fable 5.2 to send updates regularly as the run continues.